**Setting ANTHROPIC_API_KEY permanently on Windows**

`ANTHROPIC_API_KEY` is set permanently for Claude Code on Windows through the Environment Variables dialog:

1. Open System Properties → Advanced → Environment Variables.
2. Under "User variables", click "New".
3. Enter `ANTHROPIC_API_KEY` as the variable name.
4. Enter the API key as the variable value.
5. Click OK and restart the terminal.

With the variable in place, Claude Code prioritizes this key over a subscription and charges its API account at pay-as-you-go rates.